The build image at a streetlight-maintenance software vendor is kept tiny, with curl and a shell but no Anthropic SDK or `ant` CLI. A job there holds a signed identity token from its CI system and must update organization-wide access settings for Claude.

That JWT is not what the job sends to the Workload Identity Federation (WIF) endpoints of the Admin API. The SDK and CLI exchange it automatically, but a curl workload does the work itself. It trades the JWT for a short-lived `org:admin` bearer token through the same token exchange any federated workload uses.

With the minted token in `ANTHROPIC_AUTH_TOKEN`, each request to `https://api.anthropic.com/v1/organizations/` carries the API version header plus this one:

```text
authorization: Bearer $ANTHROPIC_AUTH_TOKEN
```

The `org:admin` federation rule must already exist, created by a person in the Claude Console.